**Does moving scripts into a container change what the model sees?**

A genealogy app's prototype runs scripts from Claude Opus 4.7 straight inside the application process. Before launch, the developer plans to move them into a restricted container, and he wonders whether Claude must be shown an entirely different setup.

Both designs are self-hosted versions of programmatic tool calling, the pattern in which Claude calls tools from code, and they are the same approach from Claude's perspective. Claude receives a code execution tool and a description of the available functions, then calls the tool with code.

The difference is where that code runs. In client-side direct execution (the prototype), the application runs it locally with no sandbox. In self-managed sandboxed execution (the launch plan), it runs in a sandboxed container with security restrictions such as no network egress. If the record-search functions need external resources, the second design requires a protocol for running those calls outside the sandbox.